For a monthly slide, the operations lead at a moving company asks for four counts from Claude's Security posture page history: Completed, Accepted risk, Failed and Reviewed. The developer finds only three different values in the data.

That is expected in the Activity Feed of Claude's Compliance API. On an `org_security_control_attestation_updated` activity, `status` holds the value of the attestation, which is the organization's sign-off on a control:

| On the page | `status` |
| --- | --- |
| Completed | `completed` |
| Accepted risk | `accepted_risk` |
| Attested as Failed | `control_failed` |
| Reviewed (information-only control) | `completed` |

Reviewed and Completed share one value. The feed also does not record whether a control is automatic, manual or information-only, so no field of the activity separates the two. A slide built from the feed can show one combined "Completed or Reviewed" count.